**The new-runtime-check rule in the anthropic-sdk-php REVIEW.md**

`REVIEW.md` in anthropics/anthropic-sdk-php flags as "Important" a new runtime check of an API response, including a model's tool input, or a new runtime type check of input the caller's types cover, where the code could go on without it. A clearer error for a value that would fail anyway is no reason; neither is idiom or robustness. Exempt are a null check on an optional value, a value deciding a security or permission question, a tool runner parsing tool input into the tool's declared type, and reading into an error body that may not be an object where the read would otherwise throw, with its fields passing through as-is.